**Runbook: turning on `disable_operator_only_auth`**

Operator-only authentication lets an operator service account bill a Linked billing customer without that customer's OAuth access token. This runbook switches it off, so that only a customer's own token can bill them. Claude Platform OAuth, which includes Linked billing, is a Beta Service.

**Before the change.** Confirm that a refresh token is stored for every linked customer, and that requests with their access tokens succeed. The Claude Console won't test either point. Its own check covers only `billing:attribution`, `offline_access`, and a default workspace on the app.

To confirm that a token is limited to its customer, run two negative tests. Send a request with one customer's token that names another of your user profiles, and expect `400 invalid_request_error`. Refresh the tokens, wait a few minutes, send a request with the earlier access token, and expect `401 authentication_error`.

**The change.**

1. In the Console, open the app's **Client authentication** tab.
2. Find the operator service account, turn on **Disable operator-only tokenless authentication** beneath it, and confirm in the dialog box. The API calls this setting `disable_operator_only_auth`.

**After the change.** Monitor your logs for `403 user_profile_not_billable`. It appears when the service account alone sends `bill_to: "user_profile"` for a linked customer. That customer's status remains **Linked**, so the status won't reveal the problem. Managing user profiles and sending requests that you pay for still work from the service account.

**Rollback.** Turn the same setting off.